A chief legal officer evaluating tools for his department asks three things of a case rundown: will it say whether we'll win, will it tell us whether to settle, and can it lower the risk rating on file?

For the `matter-briefing` skill in the litigation-legal plugin of Anthropic's claude-for-legal repository, the answer to all three is no, and the skill lists these limits itself.

It does not predict outcomes. The risk rating in a briefing is a captured judgment, not a forecast. It does not recommend strategy either: it surfaces questions, and counsel answers them. Finally, it does not re-triage a matter, because the skill reads and doesn't write.

If his team decides after a briefing that a rating should change, the route is `/matter-update` with field changes. The settlement question remains with his lawyers.